Devika, a backend engineer at a publishing company, has been asked to prototype a manuscript tool on her employer's Microsoft cloud account. Before writing anything, she needs to know which Anthropic models she could pick from and how she would call them.

When Claude in Microsoft Foundry became generally available, hosted on Azure, two models were offered to start: Claude Opus 4.8 and Claude Haiku 4.5. Anthropic's changelog says that both are available in the Messages API, the interface an application uses to send requests to Claude, with core capabilities such as prompt caching and extended thinking.

That list was the starting lineup, and it covers core capabilities. If Devika's prototype needs the full set of API features, or a model that is not on Azure yet, the changelog directs her to the hosted on Anthropic option in Foundry.